**Cross-browser suite here: Chromium, Firefox and WebKit, with a Playwright version pinned in our repo. Will it run as is in a Managed Agents cloud sandbox?**

Expect two problems. First, Firefox and WebKit are not installed in Claude Managed Agents (beta) cloud sandboxes. The browser provided is Chromium, at `/opt/pw-browsers/chromium`.

Second, your pinned version may differ from the one in the sandbox. A different Playwright version would look for a browser build that is not present. Have the agent use the pre-installed Playwright packages instead of installing another version. They exist for Node.js and for Python's `python3` interpreter, and they find Chromium without configuration because `PLAYWRIGHT_BROWSERS_PATH` is set to `/opt/pw-browsers`.

This describes `cloud` environments; a self-hosted sandbox has whatever your worker provides.